**Q: In the QuickBooks transaction data that month-end-prep reads, where are the category, the vendor and the receipt status?**

According to the QuickBooks reference of the month-end-prep skill in Anthropic's small-business plugin (anthropics/knowledge-work-plugins), each has its own field in the transaction register, the line-item list of the month's transactions.

The category is in `AccountRef.name`, which holds the GL (general ledger) account category. The other party is in `EntityRef.name`, which holds the vendor or customer name. Receipt status comes from `AttachmentCount`: a value greater than 0 means that a receipt is attached in QuickBooks. A fourth field, `Memo`, carries a free-text description of the transaction.